**single-cell-rna-qc: iterating on parameters**

The single-cell-rna-qc skill from the bio-research plugin in Anthropic's knowledge-work-plugins repository recommends iterating on quality control (QC) if needed. It notes that QC parameters for single-cell RNA-seq data may need adjustment based on the specific experiment or tissue type. In the skill's script `scripts/qc_analysis.py`, the adjustable parameters include `--mt-threshold`, a hard cutoff on mitochondrial percentage, and `--min-cells`, the threshold for filtering genes.